A crossword publisher doesn't want puzzle testers asking Claude for answers. A developer has written the detection logic and now needs to know what her service should send back when Anthropic asks about a prompt.

Inference hooks, offered only to Claude Enterprise organizations, posts each governed request to her AI security server and expects a JSON verdict. The status is HTTP 200 for both outcomes, and the `action` field tells them apart. A refusal looks like this:

```json
{
  "action": "deny",
  "deny_reason": "Testers solve puzzles unaided, so this request was blocked.",
  "reference_id": "scan_01HXPT4R9V"
}
```

Permission needs just one field:

```json
{
  "action": "allow"
}
```

`action` is the only required field: `allow` lets inference proceed and `deny` rejects it. She can omit `deny_reason` and `reference_id` even when denying.